A support engineer gets a ticket: Claude Desktop closed without warning twice on a warehouse planner's PC. The company blocks essential telemetry on its devices, so he has been asking users to describe each crash from memory.

The diagnostic report is the better place to look. In third-party (3P) deployments, Claude Desktop v18.19841.1 (2026-12-01) added details of recent app crashes and errors to that report. With the same release, devices that block essential telemetry began to log app crashes and some errors on the device without sending them. The engineer can ask the planner for a diagnostic report and read the crash details there.

He should also know that such devices keep crash dumps on disk until they are logged, and that these dumps can hold conversation text.